**A cross-check the API runs at agent creation**

Claude Managed Agents (beta) refuses an agent definition in two mirror-image cases involving Model Context Protocol (MCP) servers. In the first, a server is declared and no toolset points to it. In the second, a toolset points to a server that was never declared. Passing the check means that each `name` in `mcp_servers` is referenced from `tools`, and each reference there resolves to a declared server. The referencing entry is the `mcp_toolset`, as in `{"type": "mcp_toolset", "mcp_server_name": "github"}` for a server declared with the name `github`.